A search job is answered with `status: "running"`, and a second result for it enters `messages` before Claude has responded. If the second result is final, the opening running result is removed and the final one stands alone. If the second is also running, it's the one to take out, and its output is sent once Claude has next responded. Left as they are, the two results make the Claude Messages API return the async tools 400 error `each tool_use must have a single result`.